**Q: Our helpdesk got a wave of tickets: everyone had to sign in to the Microsoft 365 connector again after updating Claude Desktop. Did something break?**

One new sign-in was expected. For third-party (3P) deployments, Claude Desktop v4.29.0 (2026-10-27) changed the Microsoft 365 connector to keep each saved sign-in per `tenantId`, `clientId`, `azureCloud` and `continuousAccessEvaluation`. As a result, connected users sign in again once after that update.

Some Windows users also see a lasting difference. Where `microsoftAuthDefaultAccount` is `enabled` on Windows, they get the account picker from then on. Tell the helpdesk that the repeat sign-in happens once, while the account picker on those Windows PCs continues.